The board-minutes skill, part of Anthropic's corporate-legal plugin in the GitHub repository anthropics/claude-for-legal, drafts board and committee meeting minutes in a company's house format. Its Step 5, titled "Output and review prompts", instructs Claude to produce the full draft of the minutes. After the draft, Claude is told to add a review checklist, which opens with the line "REVIEW CHECKLIST — please verify before circulating:". The items on that list are meant to be checked before the minutes go out.